Structured outputs support six Claude 4.x models on Claude Platform. With this stable feature, the request includes a JSON schema and the response follows it. The supported 4.x model IDs, by family, are:

- Opus: `claude-opus-4-8`, `claude-opus-4-7`, `claude-opus-4-6` and `claude-opus-4-5-20251101`
- Sonnet: `claude-sonnet-4-6`
- Haiku: `claude-haiku-4-5-20251001`

Two of the IDs, `claude-opus-4-5-20251101` and `claude-haiku-4-5-20251001`, end in a date suffix.